**How organization settings reach the Claude Code CLI in Claude for Government**

Before every start, and then hourly during a running session, the Claude Code command-line tool retrieves the settings that an organization has defined on the Claude for Government **Config** page. A user who has not signed in through the agency's gateway does not receive them, because no other route carries them to the tool. The step that enables delivery is the gateway sign-in, labeled **Cloud gateway** in Claude Code. Claude Code is an early access offering in Claude for Government.